**Foundry credentials that fail authentication**

Keyless sign-in to Microsoft Foundry from the Claude for M365 add-ins depends on two settings: `entra_scope` set to `https://cognitiveservices.azure.com/.default`, and an Entra app holding the Azure Cognitive Services `user_impersonation` permission with admin consent granted. Organizations that authenticate with the Foundry resource's API key take another route and regenerate that key on the Keys and Endpoint page of Azure Portal. Both remedies address 401 Unauthorized, the error for an invalid or expired auth token.